Wei's Claude Code mod wraps only its model call in `try` and `catch`, yet when the Claude API fails, the `catch` never runs and the next line finds no text to trim. The cause is how `$.model.complete` reports problems: a Claude API failure doesn't reject the call.

The result `r` has `r.text` only when the model answered. Wei should check `r.isAnswered` first and read `r.reason` when it is `false`:

```javascript
const r = await $.model.complete({ model: 'haiku', prompt: e.args })
if (!r.isAnswered) {
  // r.reason says why the model didn't answer
  return { text: 'No answer' }
}
return { text: r.text.trim() }
```

The `try` and `catch` still have a use. The call does reject for a request that Claude Code won't send, such as one to a model that the organization blocks. A mod that handles both cases checks `r.isAnswered` and also catches the rejection.